# Questions and Answers: Operations Teams Reviewing Vendors with Claude Cowork

**What does the Operations plugin cover?**
It is built to help optimize business operations across five areas: vendor management, process documentation, change management, capacity planning and compliance tracking. It ships with `/risk-assessment` and other operations skills that a team can use as a starting point.

**Is there a skill specifically for evaluating a vendor?**
Yes. `/vendor-review`, part of the Operations plugin, evaluates a vendor and delivers three things: a cost analysis, a risk assessment and a recommendation.

**Where do the vendor's documents go?**
They go in one folder on your computer: the SOC 2 report, the questionnaire responses, the DPA (data processing agreement), the MSA (master services agreement) and your risk framework. After you grant access in the Claude desktop app, Claude reads those files and saves the scored memo and mitigation list to that folder.

**We review vendors regularly. How do we avoid setting up the context each time?**
Create a project from the working folder. Your framework, instructions and memory stay attached to the project.

**What comes out of a review?**
Claude scores the vendor against your risk framework and gives a go or no-go with the required mitigations. The task is estimated at about 10 minutes.